**The List chats endpoint in the Claude API's compliance endpoints**

Among the compliance endpoints of the Claude API, `GET /v1/compliance/apps/chats` is called List chats. It returns chat metadata, such as a chat's ID, name, timestamps and creator, and it offers filters so that a compliance review can be targeted at the chats of interest.

Results arrive in chronological order, with the earliest time first. The time that counts is chosen by the `order_by` query parameter. Its default, `created_at`, sorts chats by when they were created. The alternative, `updated_at`, sorts them by their last update. When two chats share the same value for the sort key, their ids decide the order.

The second sort key carries a restriction. It works only for an org-wide query, meaning a request that leaves out the `user_ids[]` filter. A request that sends both `user_ids[]` and `order_by=updated_at` is rejected.

Page size is capped by `limit`. A request that doesn't set it gets a maximum of 100 results, and the accepted range runs from 1 to 1000.

Longer result sets are read with cursors, which are values marking a position in the list. Each response supplies a `last_id` and a `first_id`. Sending the latest `last_id` as `after_id` fetches the next page, and sending the latest `first_id` as `before_id` fetches the previous one:

```
GET /v1/compliance/apps/chats?limit=500
GET /v1/compliance/apps/chats?limit=500&after_id=<last_id>
GET /v1/compliance/apps/chats?limit=500&before_id=<first_id>
```

A client passes these values back exactly as received. They are opaque strings whose format may change without notice, so code should never parse or interpret them.